**How withheld instructions appear in responses**

Withheld instructions, on the Claude Compliance API user preferences endpoint (beta, Claude Enterprise only), are saved instructions hidden because of certain domain claim or personal-data move history. Affected members are treated as having no instructions, even if they save new ones later. The default response omits them, and `include_unset=true` lists them with `null` for both `conversation_preferences` and `cowork_global_instructions`. Nothing in the response separates withheld from not set, so neither an omission nor a `null` proves that a member has no instructions.